**Q: Am I right that Inkbox gives the assistant its own email address and phone number, and that other people can actually contact it there?**

Yes. The Claude marketplace listing for the Inkbox plugin says it gives an AI assistant "its own communication identity," meaning a set of contact points that belong to the assistant. That identity consists of an email address, a phone number, SMS and iMessage. The listing describes these as reachable by humans and other agents alike, so a person can write to the assistant and so can another AI agent. Having a phone number does not mean the assistant takes calls, though, because voice is not part of the Inkbox connector.